**Helper arguments and Windows path from a bootstrap server**

`inferenceCredentialHelperArgs` (the arguments for the credential helper, which prints the inference token) and `inferenceCredentialHelperWindows` (the helper's path on Windows) can both be delivered to Claude Desktop on 3P by a bootstrap server. The user-consent rule that governs the helper path applies to them too. In the nested response format, `bootstrap-config-v2`, they are named `args` and `commandWindows`, and each sits next to `command` in `inference.credential`.